**Briefing for incoming product counsel: the Product Legal plugin**

*What is in it.* The Product Legal plugin, available in the Claude marketplace, includes launch-watcher and seven skills. Four of the skills review or assess: launch-review, feature-risk-assessment, is-this-a-problem and marketing-claims-review. The other three deal with setup and organization: cold-start-interview, customize and matter-workspace.

*Where to begin.* Onboarding product counsel is one of the occasions that cold-start-interview is meant for, and a fresh install is another. The interview connects to your launch tracker and reads past reviews. It also learns your risk calibration, which is the standard for risk that the plugin applies on your behalf.

*What runs every day.* The launch tracker is also what launch-watcher monitors. Once a day it checks Jira or Linear for upcoming launches that likely need legal review and flags them, so that product counsel is not surprised. Asking "what launches are coming" triggers it as well.

*If you are in private practice.* The matter-workspace skill is intended for work across multiple clients or matters. It manages matter workspaces through five operations:

| Operation | Effect |
|---|---|
| new | creates a workspace |
| list | shows the workspaces |
| switch | moves to another workspace |
| close | closes a workspace |
| detach | moves to practice level |